**Questions administrators ask before moving a Claude or Claude Console organization to SSO**

*Who should hear about the change to single sign-on (SSO)?*
All employees should, including those who won't be added to the SSO application. The notice should describe the upcoming migration and state a clear timeline for when it will occur.

*When should the implementation be scheduled?*
Pick a time that keeps disruption to a minimum.

*What does the IT team need to have ready?*
It should be prepared to help employees through the transition. The organization also needs a clear process in place for granting access to authorized users.

*Does enforcing SSO close personal accounts on the company domain?*
No. With "Require SSO for Claude" enabled, existing Free, Pro, Team, Max or Ultra accounts on the verified domain become inaccessible to users outside the SSO application, but they are not deleted. Users who are added to the application keep access to their earlier accounts.

*What should an organization use if it wants all of those personal accounts closed?*
On a Claude Enterprise plan, the organization can claim and migrate the accounts on its domain, which is the way to close every personal account there.

*Is there anything to tell people who will be left out of an enforced SSO setup?*
Yes. They should be advised to save or export their conversation history before enforcement begins, since their existing accounts will be out of reach afterward.